**Q: Am I right that panels on Small Business plugin pages are spaced by the container rather than by margins on each panel?**

That's right. In the ledger-card layout, the bordered-panel pattern from the artifact style guide of Anthropic's Small Business plugin, panels stack with `gap`, not margin. The `.page` class is a flex column that supplies the spacing:

```css
.page {
  display: flex;
  flex-direction: column;
  gap: 1.25rem;
  max-width: 840px;
  margin: 0 auto;
  padding: 2rem 1.5rem;
}
```

Panels sit 1.25rem apart in a column capped at 840px, with `margin: 0 auto` on the page itself and padding of `2rem 1.5rem`. Wide tables are handled separately: each gets its own `overflow-x: auto` wrapper so that the page never scrolls sideways.